**Counting stores while designing an agent's memory**

Ownership and access rules are the signals for dividing an agent's persistent memory in Claude Managed Agents. A design might give the company's standards, a team's conventions, and an end user's preferences each a separate memory store (beta), which adds up to three attachments on one session. That fits with room to spare. A design calling for nine on the same session does not, since a session supports a maximum of 8 memory stores.